More than 700 actions in GoHighLevel, spanning contacts, conversations, calendars, workflows, invoices, emails, social posts, AI agents and more, make up the set of MakeBox tools for GoHighLevel. That figure comes from the claude.com marketplace listing of a plugin whose name points only to deals but which, the listing says, includes every one of those tools. The plugin is Sales Pipeline for GoHighLevel.